`user_profile_id` is the Python SDK parameter that fills in the `anthropic-user-profile-id` header. On Claude Models on Google Cloud (Google managed), every Enterprise Frontier Safeguards (EFS, in beta) request that a platform makes for an end customer names that customer's user profile this way. Platforms that pass along headers from their end customers must overwrite this header with the profile ID they stored.

```python
from anthropic import AnthropicVertex

client = AnthropicVertex(project_id="my-project", region="us")

message = client.messages.create(
    model="claude-fable-5-2",
    max_tokens=256,
    messages=[{"role": "user", "content": "Hello"}],
    user_profile_id="uprof_011CZkZCu8hGbp5mYRQgUmz9",
)
```